`client.beta.deployments.unpause(id)` restarts the cron schedule of a paused scheduled deployment in Claude Managed Agents (beta); over HTTP it is `POST /v1/deployments/{deployment_id}/unpause`. The call clears `paused_reason`, the field that records why the deployment was paused, and the schedule resumes from the next scheduled occurrence. Triggers missed during the pause are not backfilled. A Python SDK example:

```python
client.beta.deployments.unpause(deployment.id)
```